**`SimpleSpanProcessor` as the wrapper for console export (Anthropic Ruby SDK)**

`OpenTelemetry::SDK::Trace::Export::SimpleSpanProcessor` is the processor that wraps the exporter when Anthropic Ruby SDK spans are to be printed to the console. Its constructor receives a new `ConsoleSpanExporter` from the same `Export` module. The finished processor is then given to `config.add_span_processor` inside `OpenTelemetry::SDK.configure`, ahead of the first Claude API call that should be traced.

```ruby
OpenTelemetry::SDK.configure do |config|
  exporter = OpenTelemetry::SDK::Trace::Export::ConsoleSpanExporter.new
  processor = OpenTelemetry::SDK::Trace::Export::SimpleSpanProcessor.new(exporter)
  config.add_span_processor(processor)
end
```